Saved credentials that appear to be gone, combined with an MCP Inspector v2 that declines to overwrite its encrypted secrets file, point to one cause. The Inspector cannot decrypt the existing file, treats it as empty, and deliberately leaves it untouched. You can delete `secrets.json` and re-enter each value, or bring back the thing that was changed or lost: the passphrase that encrypted the file.